`examples/support-desk/app/prompts/diagnostics.md` is a file in Anthropic's single-agent-loop-kit GitHub repository. It holds the prompt for the device diagnostics specialist in the support desk example for Tamberwick Home, a made-up company. The file sits in `app/`, the example's "before" system, which consists of a router plus six subagents that each have their own prompt, tools and context. That system exists to be audited and its gaps were left in, so the example's README says not to copy it as a starting point.